A library's reference chatbot reaches its catalog through an MCP connector server and has always sent the beta `mcp-client-2025-11-20`. The maintainer now wants to attach servers partway through a chat, which calls for `mcp-client-2026-09-15`, and is unsure whether to stack the two headers.

The newer beta replaces the older one. `mcp-client-2026-09-15` includes `mcp-client-2025-11-20`, so it is sent in its place. It is offered on the Claude API and on Claude Models on Google Cloud (Anthropic managed), which the maintainer should compare with where the chatbot runs.

The swap changes the shape of some responses. When the API fetches a server's tool list, the response starts with one `mcp_tool_listing` block per server fetched, so code that reads `content[0]` must skip them. Adding a server's tools in a message also requires `inline-tools-2026-09-15`.